`stream.text_stream` in the Anthropic Python SDK yields the text of a Claude Messages API response as it arrives. Open the stream with `client.messages.stream()` as a context manager in a `with` statement, then loop over the attribute inside that block. This example sends "Hello" to `claude-opus-5-6` and prints each piece without a trailing newline.

```python
client = anthropic.Anthropic()

with client.messages.stream(
    max_tokens=1024,
    messages=[{"role": "user", "content": "Hello"}],
    model="claude-opus-5-6",
) as stream:
    for text in stream.text_stream:
        print(text, end="", flush=True)
```